**How a Slack channel receives access set at a higher level**

A Slack channel where Claude Tag operates can have connectors, repositories, domains, plugins, and instructions that nobody added on that channel's own page. They arrive by inheritance: a named set of these items, called a bundle, passes from the Slack level to workspaces and from a workspace to its channels. To give one channel more than the default, an admin opens its page, clicks **Add** under **Claude's access**, and picks **Bundle**, **Connector**, or **Domain**. Claude Tag, available on Team and Enterprise plans, calls this per-channel access configuration.